**Our shared config sends both `temperature` and `top_p` on every completion. Is that safe once the OpenAI client targets Claude?**

It isn't. In Claude's OpenAI SDK compatibility layer, a request containing both `temperature` and `top_p` returns a 400 error, so at least one has to go. On its own, `top_p` is passed through to the model, and newer models are strict about it: Claude 4.7 and later models and Claude Mythos Preview return a 400 error for any value except `0.99`, which is the default. Since the only accepted value is the one you'd get anyway, omit `top_p` for them. Those same models also reject a `temperature` below 1, so the clean fix is to remove both fields from the config when calling them.